Hannah coordinates volunteers for a food bank and knows her Claude allowance comes back every week at the same time. She's holding a free top-up and hesitates, worried that using it on Saturday would push her regular refill to the following Saturday and throw off her Monday scheduling work.

That won't happen. The top-up is a Claude limit reset, an occasional offer for eligible plans, and redeeming it leaves the weekly schedule untouched. Whichever type she has, five-hour, weekly, or Fable, her weekly limits go on resetting on the usual day and at the usual time. If her refill normally arrives on Monday, it still arrives on Monday. She can redeem the reset by opening Settings > Usage in Claude on the web, Claude Desktop, or Claude Mobile and clicking "Reset for free," then confirming.